# Tracing the IDs: what each cURL call consumes and produces

One way to learn the raw HTTP flow of Claude Managed Agents is to follow each value from where it originates to where it is used. The flow below assumes that an environment, `env_abc123`, already exists.

**The key feeds the headers.** The exported variable is read into the `x-api-key` header. The same bash array fixes the JSON content type, API version `2026-10-21` and the beta `managed-agents-2026-04-01`. These raw calls are meant for work without an SDK or for cases where HTTP itself is needed.

```bash
export ANTHROPIC_API_KEY="your-api-key"
HEADERS=(
  -H "Content-Type: application/json"
  -H "x-api-key: $ANTHROPIC_API_KEY"
  -H "anthropic-version: 2026-10-21"
  -H "anthropic-beta: managed-agents-2026-04-01"
)
```

**The headers feed every request, and the first request yields an agent ID.** The `[...]` below stands for the tool entries.

```bash
curl -X POST https://api.anthropic.com/v1/agents "${HEADERS[@]}" \
  -d '{"name": "Coding Assistant", "model": "claude-opus-5-6", "tools": [...]}'
# -> { "id": "agent_abc123", ... }
```

**The agent ID and environment ID feed the session.** A third field enables `async_tools`.

```bash
curl -X POST https://api.anthropic.com/v1/sessions "${HEADERS[@]}" \
  -d '{
    "agent": { "type": "agent", "id": "agent_abc123", "version": 1 },
    "environment_id": "env_abc123",
    "async_tools": { "type": "enabled" }
  }'
# -> { "id": "sesn_abc123", ... }
```

**The session ID feeds the trace address.** It becomes the final segment of `https://platform.claude.com/workspaces/default/agents/sessions/sesn_abc123`. One other segment depends on the key exported at the start: `default` fits a key from the Default workspace, and a key from any other workspace calls for that workspace's ID there.